`[EXEC_NO_INPUT]`, worded as `Commands on <host> get no input`, is an error that Claude Desktop can report while setting up an SSH remote session. The first place to look is the user's shell startup files on the remote host, such as `~/.bashrc` or `~/.zshenv`, which the user should keep from asking questions in non-interactive shells. If none of those files asks anything, the host's administrator has to let SSH commands receive input.